# Tools and agents in the TypeScript Bedrock SDK

Anthropic's TypeScript Bedrock SDK, published as `@anthropic-ai/bedrock-sdk`, gained its tool and agent features over about two and a half years. Knowing which release brought which feature tells a developer whether an installed version is recent enough for the job.

Basic support for tools came first, in version 0.10.0 on 2024-05-30. More than a year later, version 0.25.0 (2025-09-17) added the `toolRunner` helpers to the client. Streaming changed in version 0.31.0 (2026-06-18), which began parsing partial tool JSON input lazily.

Version 0.33.0 (2026-08-19) widened the set of tools. It added two toolsets, one for computer use and one for browser use. The notes for that release also recorded that the Files API and the Skills API had become generally available (GA).

Claude Managed Agents appears in two separate releases, and the order matters. Version 0.35.0 (2026-10-14) added `execution_identity` to Managed Agents agents. Support for Claude Managed Agents on Amazon Bedrock arrived later, in version 1.2.0 (2026-12-01). A developer who wants Managed Agents on Bedrock should therefore look to 1.2.0, and should not take the mention of `execution_identity` in 0.35.0 as the start of that support.

In short form, the sequence ran as follows: tools in 0.10.0, `toolRunner` helpers in 0.25.0, lazy parsing of streamed tool input in 0.31.0, computer use and browser use toolsets in 0.33.0, `execution_identity` in 0.35.0, and Managed Agents on Amazon Bedrock in 1.2.0.